**Q: Our team keeps asking in chat whether a deploy went out, and someone has to go look at Vercel every time. We already use Claude Tag. Can Claude answer that for us?**

Yes. Once an admin connects Vercel to Claude Tag, Claude can check Vercel deployment status and logs. That ability is available in any channel where the Vercel connector is on. A connector is the link that an admin sets up between Claude Tag and an outside service, in this case using a Vercel access token. It is added under Organization settings > Claude Tag > Claude's connectors. Pair it with the Vercel plugin from Anthropic's plugin marketplace so that Claude knows how to call the Vercel API.